An operations manager at a logistics firm used Claude through her company's Team plan. A developer on her staff worked with Claude only through the API Console. Both heard that Anthropic was giving away four months of the Max plan for referring new users, and both wanted in. The giveaway was the Claude 4 Invite Contest, and neither kind of access qualified. The contest was available only to Free, Pro and Max plan users, while Team, Enterprise and API users were not eligible to participate. Age mattered as well: participants had to be at least 18 years old. The manager's 17-year-old nephew, who asked about entering after overhearing the conversation, was therefore excluded too, whichever plan he might have chosen.